**Decision Guide: Observing, Running and Checking an App with the Expo Plugin**

Three skills in the Expo plugin for Claude deal with looking at an app: `eas-observe`, `eas-simulator` and `eas-update-insights`. One condition applies before any choice is made. The plugin's marketplace listing labels these three "EAS service (paid)," and it gives the same label to the other three skills it shows, `eas-app-stores`, `eas-hosting` and `eas-update`.

**Does the task involve EAS Observe?** Choose `eas-observe`. Its description says to use it for anything related to EAS Observe. That includes adding the `expo-observe` package to an Expo project, and the description names the AppMetricsRoot/ObserveRoot HOC (higher-order component), markInteractive and ObserveInteractiveMarker.

**Does the app need to run on a simulator?** Choose `eas-simulator`. It runs and controls a user's app on a remote iOS or Android simulator hosted on EAS cloud. This skill carries an instruction about order: read it before running any `eas simulator:*` command, because it has the current syntax.

**Has an over-the-air (OTA) update already been published?** Choose `eas-update-insights`, which checks the health of published EAS Update releases. The measures it names are these:

- crash rates
- install and launch counts
- unique users
- payload size
- the split between embedded and OTA users per channel